With one afternoon to spare, a developer at a bike-rental chain needs to cut the invented answers in a Claude prompt that reads maintenance logs, and he can't rebuild the pipeline. Two fixes from Claude Academy's Introduction to Evals course fit, since each takes only a line or two added to the prompt he already has. The first is to let the model say "I don't know": state in the prompt what to return when the document doesn't hold the answer, such as `null`. The second is to quote before answering: have the model pull out the sentence that supports its answer first, and then answer from that sentence, so every answer matches a sentence in the log. After adding both, he reruns the same test cases to see whether the unsupported answers drop.